A biology postdoc named Hana copied an API key out of a lab chat message into her shell profile. Claude Code now answers with `Invalid API key · Fix external API key`, followed by more text:

```text
Invalid X-Api-Key header value from ANTHROPIC_API_KEY: it contains a line break at character 41 (120 characters on 2 lines).
```

She is about to ask the lab manager whether the key was revoked. The trailing description points elsewhere: the API never saw this key. Claude Code found a character that HTTP headers can't carry and stopped the request before sending it. Such characters include a line break, a NUL byte, or anything above `U+00FF`, like a curly quote or zero-width space. Here a stray line break sits at character 41, so Hana should set `ANTHROPIC_API_KEY` again without it.